**Q: I've kept books for clients for years, and our firm has its own way of doing things. Is there anything in Claude for a practice like ours, as opposed to a single business?**

A: That is the purpose of the Intuit Accountant Suite plugin for Claude. It lets accountants manage all of their clients' books in one place and apply their firm's own standards of practice. Claude can help with routine work such as categorizing transactions and reconciling statements, and the accountant approves changes before they are saved. Anthropic launched the plugin with Intuit on December 8, 2026, in beta and in the U.S. It is separate from QuickBooks in Claude, the plugin launched the same day for business owners.